**Q: I want Claude Tag answering in a Slack channel we share with agency guests. How do Channel only and Full access differ?**

Both values of **How should Claude work in channels with guests** let Claude reply, and they differ in what it can draw on.

With **Channel only**, Claude runs with channel-only access while a guest is present. The channel's own instructions still apply, but bundles, connections and instructions inherited from the workspace or organization don't.

With **Full access**, Claude uses everything the scope gives it: bundles, connectors and instructions from the workspace and the **Slack** page, plus repositories, memory and skills. It still won't search the workspace, look up people or channels, or read other channels there.

Under every value, guests in the channel can read what Claude posts.